At a construction supplier, a developer checks on an application made through the vendor of a Claude-based quoting tool and finds that the page says **Not eligible yet**. His first idea is to fill in the whole form again that afternoon.

The page itself decides the next move. For Enterprise Frontier Safeguards (EFS, in beta), **Not eligible yet** on the application's page in the Verification Portal, Anthropic's site for applying to programs, has two possible causes: Anthropic didn't approve the application, or an approval ended. A company that was approved earlier can therefore see this status too.

He reads the rest of the page and follows one of two paths:

* If it says when the company can apply again, he waits until then and clicks **Apply again**.
* If it doesn't say, he clicks **Contact support**.